Expense sheets from film shoots are reconciled by an agent on Claude Opus 5 that uses 100M input and 20M output tokens a month. The producer wants a smaller bill without shrinking the workload.

Claude Opus 5.5 lowers the price from $5 / $25 to $4 / $20 per million tokens (input / output), with cache reads at $0.20. Ignoring caching, this bill drops from $1,000 to $800. The 1M context, 128K output, tokenizer and feature set stay the same.

The developer must first handle four breaking changes on Claude Opus 5.5:

1. Thinking can't be disabled. Effort, default `medium`, is the only control.
2. Forced `tool_choice`, which compels a tool call, returns a 400.
3. Thinking blocks, which hold the model's reasoning, are tied to the model and the conversation.
4. Computer use needs `computer_toolset_20260801`.

Claude Opus 5.6, the current Opus, has the same price as Claude Opus 5.5.